A procurement officer asks who has been reshuffling Claude seats this month, and on the same day the security team asks when keys were issued or withdrawn. One feed answers both: the Claude for Government Compliance API, a read-only stream of administrative audit events covering the most recent 30 days.

For the security team, credential events include `api_key.created` and `api_key.revoked`. For procurement, seat and tier events include `seat_allocation.set`, `seat_allocation.tier_assigned`, `seat_tier.created`, and `seat_tier.updated`. Changes to configuration have their own category, which includes `org_config.capabilities_set`. Each event's `actor` object shows who performed the action. An administrator can narrow a request to the relevant types by repeating the `activity_types[]` query parameter once per type, with the brackets included.